Once installed, the PlanetScale plugin lets Claude access a user's PlanetScale resources through natural language. Its Claude marketplace listing suggests prompts for reaching data, including "List all databases in my PlanetScale organization", "Show the schema for the users table on the main branch" and "Find the slowest queries hitting my production database".